Reviewers choosing between competing layouts benefit from seeing them next to each other. A team weighing a card-based profile page, a left-sidebar version and a top-tab version, or a single-page checkout against a multi-step one, can ask Claude to produce all of them at once. In Claude Design, the request that gives this side-by-side view is to place every approach on a separate artboard, the canvas frame that holds one screen.